The choice between **Internal use** and **Customer use** in Anthropic's Verification Portal has lasting effects for a linked AWS account or Google Cloud project. First, it affects which access levels work, because some work only with **Internal use**. Second, you can't revise it on your own: changing the answer after the fact requires Anthropic support. Work out which description fits the account before you select one during linking.